**The Check again button in Claude Code Projects**

**Check again** is the button to click after you finish a GitHub setup step that was incomplete, provided the **New project** dialog offers it. The dialog and the project page both name the missing step, which is one of connecting your GitHub account, installing the Claude GitHub App, or authorizing SSO, and they link to the place where you complete it. Follow the link and finish the step before clicking. Projects are in public beta on Pro, Max, Ultra, Team, and Enterprise plans.